Samir ran `npm publish --access public` for his TypeScript MCP server, then closed the terminal without reading the output. Now he cannot tell whether the release went through, and it matters: the MCP Registry, currently in preview, hosts metadata rather than artifacts, so a package-based server's package must be on npm before the server is published to the MCP Registry.

A browser answers the question. Samir visits the package's npm URL. For a package named `@my-username/mcp-weather-server`, the address is https://www.npmjs.com/package/@my-username/mcp-weather-server, and he substitutes his own package name. Once he sees the package there, he can move on to installing the `mcp-publisher` CLI tool and publishing the server's metadata.